An empty approval queue can be the symptom of a tool and a prompt working against each other. If a Claude agent can surface a payment only by calling a tool that pauses for human approval, and its system prompt forbids initiating payments, it has been told not to make the very call the approver is waiting on. The prohibition comes from Anthropic's "Payments, account numbers, and financial records" block. Supply a distinct request-or-queue tool, or cut the sentences beginning `Never initiate` and `Prepare the payment request` while keeping human approval on every payment call.